# A conversation about renaming an agent file

Two engineers maintain a repository of Claude API resources with `ant apply` (`ant` CLI 1.30.0 or later), which tracks them in the lockfile `claude-lock.json`.

**Priya:** I want to rename `agents/reviewer.md` to `agents/code-reviewer.md`. Will it still be read as an agent?

**Tom:** Yes. The kind comes from a top-level `type` field first, then the directory the file is directly in, then a name prefix like `environment_staging.md`. Yours is in `agents/`. Only vaults ignore the prefix rule, so those need `vaults/` or `type: vault`.

**Priya:** So the same agent just gets a new path?

**Tom:** No. The new name declares a new agent. The old one is handled like any deleted file: it stays in place and you get a warning. A run with `--prune` archives it. For a skill, pruning deletes it.

**Priya:** What about our deployment?

**Tom:** It points at the agent by relative path, so update that line in `deployments/nightly.md`:

```yaml
agent: ../agents/code-reviewer.md
environment_id: ../environments/cloud.yaml
resources:
  - path: ../memory_stores/review-notes.yaml
    access: read_write
```

The memory store entry shows a path inside an object, and `access` is kept alongside it. Agent and skill references are pinned to the version just applied, so later edits to the agent file update the deployment in the same run.

**Priya:** Then I run a bare `ant apply`?

**Tom:** With no arguments it reconciles the files the lockfile already tracks. Your renamed file is untracked, so at a terminal it will be listed with an offer to add it. `ant apply .` applies the whole directory.